Running out of AI capacity by the middle of the month, then limping along until the next billing cycle, was a major enterprise pain point described in an Anthropic case study; customers could not estimate their budget. The response was predictable billing with higher token limits and daily resets, made possible by Max plan subscriptions and cost-efficient access to Opus 4.1. The company that delivered it, and had ranked it as its top priority, was AI coding agent provider Zencoder.